**Questions and answers: the Swift package that brings Claude to Apple's Foundation Models framework**

*What is the package, and when did it appear?*
It is a Swift package for calling Claude from Apple's Foundation Models framework. Anthropic announced it as a new beta release in the claude.com changelog on June 9, 2026.

*What role does Claude take inside the framework?*
Claude is added as a `LanguageModel`, specifically a server-side one. Apple's own model is an on-device model, so an app that adopts the package has a model on the device and Claude on the server side.

*Why would an app use both?*
Anthropic's explanation is a division of work. Quick, local tasks can remain on the device, while other requests can be passed to Claude.

*Which requests are candidates for the handoff?*
The announcement lists four cases: a request that needs web search, one that needs code execution, one that needs code generation, and one that needs multi-step reasoning. An app can hand off to Claude when a request calls for any of these.

*How is the announcement filed in the changelog?*
The entry is titled "Call Claude from Apple's Foundation Models framework" and carries the label Beta next to its date. Two descriptive fields accompany it: API is given as the account type, and Engineering is given as the department.